Team members who want to see which Claude artifacts their coworkers have shared, and then build on that work, have a place to look for them. Anthropic's product update on this also mentions a public page for ideas. The new page that helps a team find what coworkers share in Claude is called the Explore page.